Finding structural homologs that sequence alone would miss calls for a search by 3D structure. In Anthropic's Claude Science, that search runs over AlphaFold DB, PDB100, ESMAtlas, and CATH with the `foldseek` skill. Domain identification and remote homology take the other route: phmmer, hmmscan, hmmsearch, and jackhmmer perform profile and sequence searches over Pfam, UniProtKB, and Reference Proteomes, and the skill providing them is `hmmer`.